**Q: I don't use auto mode in Claude Code. With Code Mode on, do I approve the whole script once, or each action inside it?**

Each action, wherever your mode would normally ask. Code Mode is the experimental feature in which Claude writes JavaScript that makes tool calls such as Bash, Read, or Edit. In permission modes other than auto mode, Claude Code prompts you for every tool call in that code that would prompt you in the same mode.

How many prompts you see therefore follows from the mode you picked. In `bypassPermissions` mode, for example, code can run from start to finish without a prompt, apart from some calls such as actions that no mode auto-approves. Auto mode differs because its classifier reviews the piece of code before it runs.